**What are dynamic workflows in Claude Managed Agents?**

*Q: New here. I want several Claude agents to split up a big job and move through it in stages. Is there a feature for that, and what is it called?*

The name you want is dynamic workflows, part of Claude Managed Agents (beta). In a dynamic workflow, many agents work through the pieces of a job in phases.

It suits two shapes of work. One is a team of agents. The other is work that fans out, where a single job breaks into many pieces, for example a review that covers hundreds of documents. Your description of splitting a job and moving through stages matches that pattern.

Keep in mind that each agent in a run consumes tokens, so the session needs a budget.